Memory-safety bugs in C code are the target of one Claude Agent SDK example in the Claude Cookbooks. Its agent builds a threat model of the C target, searches the code with the built-in file tools `Read`, `Grep` and `Glob` rather than custom file-access code, and sorts what it finds into a report that a reviewer can act on. This is recipe 06, "The Vulnerability Detection Agent," with its notebook at `06_The_vulnerability_detection_agent.ipynb` and supporting modules in `vulnerability_detection_agent/`.